**Q: Where does the demand letter end up once `/demand-draft` is finished, and what's in it?**

The `/demand-draft` skill, part of the litigation-legal plugin in Anthropic's claude-for-legal GitHub repository, saves its primary output here:

```
~/.claude/plugins/config/claude-for-legal/litigation-legal/demand-letters/[slug]/draft-v[N].docx
```

In that path, `[slug]` is the identifier for the demand and `[N]` is the draft version. The file is produced with the `docx` skill and laid out as a letter. It runs in this order: letterhead or sender address block, date, recipient address block, Re: line, salutation, body, closing and signature block. The signature block follows the intake, which is the completed demand record the skill drafts from, and the body follows the chosen template and the skill's drafting rules.